A property-management firm has just finished Claude Console setup so its tenant-email sorter can call the Claude API without a static key. The developer writing the deployment config asks the admin which values to send over.

Under Workload Identity Federation, the workload trades its identity provider's JWT for an Anthropic token, and every such token-exchange request carries three identifiers. They are the federation rule ID (`fdrl_...`), the service account ID (`svac_...`) and the organization ID. The first two belong to resources that the **Connect workload** wizard creates, so the admin should note them. Naming the rule matters because Anthropic does no implicit rule search.

A fourth value depends on the rule. When it covers more than one workspace, the request must also set `workspace_id` to one of them, or the exchange fails. The firm's rule spans two workspaces, so the admin includes that ID too.